Earlier phases have to be finished before Anthropic's clinical-trial-protocol skill writes the operations and statistics parts of a protocol. If `waypoints/02_protocol_foundation.md` (the Phase 2 output) or `waypoints/03_protocol_intervention.md` (the Phase 3 output) cannot be found, the user sees an error asking for Phases 2 and 3 to be completed first. An error is likewise shown when `step_3_status` indicates that Step 3 is unfinished. Both checks belong to the error handling of Step 4 of the skill, in the anthropics/life-sciences repository.